**User-level and organization-level Agent Skills in cloud-hosted agents**

User-level skills (available across all of one user's projects) and organization-level skills (such as those an admin deploys) do not exist inside the environment of a sandboxed or cloud-hosted agent. To offer these Agent Skills, the agent's developer has to provision them from an external source. Possible mechanisms include cloning a configuration repository, accepting skill URLs or packages through the agent's settings, and letting users upload skill directories through a web UI.